**Asking Claude for a four-part cited memo**

To receive a memo with a question presented, a short answer, a discussion grouped by authority and open issues, all backed by citations from Thomson Reuters research, a user of Claude Cowork can paste a few sentences: "Research this question. Surface the relevant case law and regulatory guidance via Thomson Reuters and draft a research memo: question presented, short answer, the discussion grouped by authority, and a list of open issues. Cite every proposition to the source you relied on." This is the prompt that Claude Academy recommends for legal research.